**`--disable-slash-commands` and agent file loading**

`--disable-slash-commands` is a Claude Code startup flag that also affects filesystem-based subagents, the agents defined as markdown files. A session started with it doesn't watch `~/.claude/agents/` or `.claude/agents/`. As a result, that session always needs a restart to load new agent files, whereas other sessions normally pick them up within a few seconds.